Get Work Item is an operation of the beta Environments API on the Claude platform. It is a GET request whose path contains two identifiers, `{environment_id}` for the environment and `{work_id}` for the work item. The call retrieves detailed information about that one specific work item.

```
GET /v1/environments/{environment_id}/work/{work_id}
```